**Q: Is an anonymous `AsyncStreamResponse.Handler` class the only way to detect the end of an async Claude stream in Java? Our codebase is all future chains.**

No. The Anthropic Java SDK also exposes stream completion as a future. Subscribe with a plain lambda, call `onCompleteFuture()` on the result, and attach `whenComplete`. The stream failed if `error` is non-null; otherwise it finished with no more chunks to deliver.

```java
client.async().messages().createStreaming(params)
    .subscribe(chunk -> IO.println(chunk))
    .onCompleteFuture()
    .whenComplete((unused, error) -> {
        if (error != null) {
            throw new RuntimeException(error);
        } else {
            IO.println("No more chunks!");
        }
    });
```

Note the difference in the check: the handler's `onComplete` receives an `Optional<Throwable>`, while this callback compares against `null`. Above, `client` is an `AnthropicClient`, `params` is a `MessageCreateParams`, and `IO.println` assumes JDK 25.